# Decision guide: does the Zoom plugin's React Native video flow fit your project?

Anthropic's knowledge-work-plugins repository on GitHub includes a partner-built Zoom plugin for Claude. The plugin's general skill contains a use case named "React Native Video Sessions", written for custom mobile video session products in React Native. Three questions show whether a project matches it.

**1. Who designs the interface?** The use case is meant for teams that need full custom UX. It names the Zoom Meeting UI as the thing such a product is not using.

**2. What are the platform and package?** The flow assumes iOS/Android apps that use `@zoom/react-native-videosdk`.

**3. Which features does the session need?** The use case covers helper-based features. Chat, share, recording and transcription are the examples it gives.

## If the project matches

Work through the two skills that the use case chains together, in this order:

1. `video-sdk/react-native`
2. `zoom-oauth`

Plan for a backend component as well, because the mobile app does not sign its own token in this flow. The backend signs the Video SDK JWT (JSON Web Token), and that token is short-lived. The app then joins the session with a tokenized config.

## A sample match

Suppose a team is building a tutoring app for iOS and Android in React Native. It wants its own session screens, plus in-session chat and screen content shared between tutor and student. The interface is custom, the package is `@zoom/react-native-videosdk`, and chat and share are helper-based features, so all three conditions hold.